**Design note: one in-process MCP server for unrelated tools in the Claude Agent SDK**

Our support agent is built on the Claude Agent SDK in TypeScript and needs three custom tools, meaning functions we write that Claude can call during a conversation. One queries the orders database, one forwards requests to an internal API gateway, and one renders a chart as an image. The open question was whether each kind of tool needs its own server.

It does not. The SDK exposes custom tools through an in-process MCP server, built with `createSdkMcpServer` in TypeScript or `create_sdk_mcp_server` in Python, and a single server can hold tools of different kinds next to each other. A database tool, an API gateway tool and an image renderer can all go in one `tools` array, so we will ship one server.

The tools also return different kinds of results, and those patterns can be combined in the same server:

- The database tool sets `structuredContent` on its result to return machine-readable JSON.
- The gateway tool returns `isError: true` on failure, so we compose the message Claude reads instead of surfacing the raw exception.
- The renderer puts an `image` block in its content array. A `resource` block would serve for files.

**Growth plan.** Other teams want to add tools, and the server could reach dozens. At that size the feature to rely on is tool search, which defers loading tools until Claude needs them. Tool search is on by default, so our logs may already show a `ToolSearch` call when Claude loads a deferred tool schema. Anyone reading those logs should expect that call.